The pre-built agent toolset of Claude Managed Agents (beta) is selected with the tool type `agent_toolset_20260401`. A single entry in the agent's `tools` field enables writing code, reading files, searching the web and more. Its permission policy is `always_allow` unless you configure one. MCP tools and custom tools go in that same field, next to the toolset.

```json
"tools": [
  {"type": "agent_toolset_20260401"}
]
```